**Q: A colleague keeps saying we should value our target off past takeovers. What is that method called, and what does it capture?**

The method is precedent transactions analysis. The valuation reference of the initiating-coverage skill, in the equity-research plugin of Anthropic's anthropics/financial-services repository, describes it as valuing a company by the prices paid for similar companies in M&A (merger and acquisition) transactions.

According to that reference, the result reflects control premiums and strategic value. A control premium measures how far the offer price exceeds the target's stock price shortly before the announcement. Trading comparables differ in that they rest on public market valuations of similar companies and reflect current market sentiment and relative valuation.